Better use cases ultimately come from a team's own creativity, and that creativity is unlocked when people have both the chance and the backing to build things for themselves. This reasoning lies behind one executive's recommendation for teams new to Claude Cowork, a product offering agentic capabilities for non-technical knowledge work: begin with the Cowork training, then support people in building. The advice was given to Anthropic by Blank Metal's Chief Revenue Officer, Elli Rader, whose firm has trained more than 700 people in Claude Code and Cowork.